A freelance translator is curious about lessons on Claude but dislikes logging in before he knows whether the material suits him. He also wants a record of how far he gets if he decides to work through a whole course.

Claude Academy, the site at academy.claude.com for learning Claude and AI, treats those two needs differently. Anyone can browse its courses and tutorials on the web without signing in, so he can look around first. Tracking progress and earning completion badges are the features that require signing in.

When he finds a course worth finishing, he selects Sign in on Claude Academy and uses his Claude account. Once he has signed in that way, he can track his progress and earn completion badges.